# Debug log search strings for Claude Code mod drawings

When a mod's pane or its row in the band above the prompt doesn't show, the debug log is the place to search. Start an interactive session with `claude --debug` to write one. The "tree" below is the structure of elements that a mod's `ui.render` hook returns.

| Search for | When | What to do with a match |
| :- | :- | :- |
| `ui.render hook skipped` or `does not validate` | Your band row is missing while another mod's shows | Your tree is invalid. Correct what the line names. |
| `past the limits of the band` | Your band row is missing while another mod's shows | The rows share one tree's limits and exceed them together. Reduce your tree, or ask the other mods' authors to reduce theirs. |
| `a hook returned a tree that does not validate` | The reason in a `hook skipped` line is cut short | Read the rest of the reason there. |

The third search belongs with a pane or band that is empty or displays Claude Code's usual content, which means the hook's tree failed validation. The `hook skipped` line gives the mod's name and the reason, as this one does for a `Box` in a pane:

```text
first-mod: ui.render hook skipped: returned the wrong shape (a tree Pane refuses: Box prop "flexDirection" must be one of row, column, row-reverse, column-reverse)
```

No match is also a result. If your band row is absent and the strings in the first two table rows appear nowhere in the log, suspect another mod of hiding or covering it. Disable the other mods one by one, and when the row reappears, ask the author of the mod you just disabled to change it.